`concepts/high-level-scenarios.md` is the file on production bot architectures in the `meeting-sdk/linux` skill of the partner-built Zoom plugin for Claude. It documents four scenarios for bots built with the Zoom Meeting SDK on Linux: scenario 1 is a transcription bot, scenario 2 a recording bot, scenario 3 an AI meeting assistant, and scenario 4 a quality-monitoring bot.